**zoom/videosdk-vue-nuxt-quickstart**

zoom/videosdk-vue-nuxt-quickstart is the GitHub repository that the Zoom plugin for Claude names as the official quickstart for using the Zoom Video SDK with Vue 3 and Nuxt 3. The reference appears in the plugin's Video SDK web framework-integrations guide, kept in anthropics/knowledge-work-plugins under `partner-built/zoom-plugin`. The guide's table of official samples lists the repository for Vue/Nuxt on the `main` branch, at https://github.com/zoom/videosdk-vue-nuxt-quickstart.